The `anthropic_beta_bedrock_memory` resource in the Anthropic Terraform provider supports import with the `terraform import` command. The import ID is made of two parts joined by a slash: the ID of the memory store (`memstore_...`) first, then the ID of the memory (`mem_...`).

```shell
terraform import anthropic_beta_bedrock_memory.example_beta_bedrock_memory '<memory_store_id>/<memory_id>'
```